**Which threaded request matches threadless behavior for async results?**

Teams moving an async-tool agent onto message threads (Claude Messages API beta, `message-threads-2026-08-12`) may wonder whether results that worked without `thread` still go through. The answer depends on the request type. On a turn that only appends new messages, known as a continue request, a result may be met with a 404 `thread_not_found`. Parity with threadless requests holds for the turn that sends the whole conversation and starts a thread, which is the create request.